A code change can reach merge with no person having reviewed it, provided the team's approval policy, written as a file in the repository, and its rules allow that. What merges is determined by the organization's settings together with its GitHub branch rules. Anthropic stated this on November 23, 2026 when announcing the beta of Claude Ship.